`tool_use` blocks named `bash` are the calls an application must act on when using the Claude API bash tool. In Python, test each content block's `type` and `name`, run the `command` from its `input`, and record one result per block:

```python
tool_results = []
for content in response.content:
    if content.type == "tool_use" and content.name == "bash":
        result = bash_session.execute_command(content.input.get("command"))
        tool_results.append(
            {"type": "tool_result", "tool_use_id": content.id, "content": result}
        )
```

`bash_session` is your persistent shell; `restart` inputs need their own branch, omitted here. All the collected results go in the next `user` message.